**Q: We serve hundreds of businesses through one Claude API organization. If one of them misuses Claude, does our whole account get restricted?**

User profiles on Claude Platform exist for this situation. A user profile represents one end customer, and it lets Anthropic separate that customer's API traffic from your own usage and from the traffic of every other customer you serve. With that separation in place, a safety enforcement action, such as a restriction or a ban, can land on the one user profile involved and not on your entire organization. You can create and use a user profile without handing Anthropic identifying information about the customer behind it.